An escape room franchise wrapped its labeling job in a loop that repeats any "not found" response. It helped with Claude projects made a minute earlier, but now the job spins forever on a mistyped ID.

The loop is too broad for Claude Platform's Admin API for project tags (in beta, header `ce-project-tags-2026-10-09`). A `404` on a request for one project or one tag key means that the API can't find it, and the thing to do is check the ID.

There is a single exception. A project created moments ago can return `404` for a short time, so that request is worth sending again. The SDK doesn't retry it, which makes the retry the job's responsibility. The loop should run only for just-created projects; any other `404` for a project shouldn't be retried.